A founder is weighing a new financing offer and wants to see how it would change everyone's ownership, and what a sale of the company might look like afterward. Her company is a Carta cap table customer, so its record of equity ownership lives in Carta.

The Carta integration for Claude, listed on the Claude marketplace, covers both questions. According to the listing, cap table customers can pull cap table ownership, 409A valuations and stakeholder details. A 409A valuation is an appraisal of a private company's stock value. The listing also says they can model pro-forma rounds, which are projected financings, and analyze exit scenarios. After adding the integration with "Add to Claude," she can pull current ownership, model the offer as a pro-forma round, and then analyze exit scenarios without switching to another tool.